The maintenance window for a self-hosted Claude Managed Agents upgrade begins when you stop running work. Order matters in that first step: sandboxes stop before the server does. If they are stopped after the server is gone, they lose any memory store files that they haven't saved. The rule holds on both Kubernetes and Docker Compose.